Kofi, a backend engineer at a publishing house, expects his Python client to download a template with blanks in it from an MCP (Model Context Protocol) server. He is about to write search-and-replace code to fill those blanks on the client side.

With MCP prompts, which are reusable message sets defined by a server, the substitution is the server's work. The client only names the prompt and supplies values in an arguments dictionary:

```python
async def get_prompt(self, prompt_name, args: dict[str, str]):
    result = await self.session().get_prompt(prompt_name, args)
    return result.messages
```

The MCP server then generates the complete prompt, placing the supplied values where they belong. What arrives in `result.messages` is already filled in, so Kofi can drop the replacement code and pass the conversation directly to Claude.